# Questions and answers: automatic updates and the Claude Desktop offline package on Linux

These answers cover the offline `.deb` of Claude Desktop on third-party (3P) on Ubuntu 22.04 or later.

**Can I add my apt repository for the offline package to `unattended-upgrades`?**
Don't. If a single download fails, `unattended-upgrades` also skips Ubuntu's security updates.

**How do devices update without someone typing a password?**
Updates require administrator rights. Add your repository to each device's apt sources, and have a systemd timer or your management agent run these as root once a day:

```bash
dpkg --configure -a
apt-get update
apt-get install -y --only-upgrade -o DPkg::Lock::Timeout=600 -o APT::Keep-Downloaded-Packages=false claude-desktop
apt-get clean
```

A failure in one command shouldn't prevent the others from running.

**The job reports success. Is the device current?**
Not necessarily. With your repository down, the commands can succeed and install nothing, so monitor the version on each device.

**Can anything else hold up Ubuntu's security updates?**
Yes. After an interrupted install from a `.deb` file, `apt` installs no other package, security updates included, until you rerun the install command.

**I switched to the standard package. Why doesn't Claude Desktop upgrade unattended?**
The offline package disabled that for Claude Desktop. If you set `CLAUDE_DESKTOP_ADD_REPO` in `/etc/default/claude-desktop`, remove the line. Then delete the repository entry you added and reconfigure, so the package creates its own entry along with the setting for unattended upgrades:

```bash
sudo rm -f /etc/apt/sources.list.d/claude-desktop.list /etc/apt/sources.list.d/claude-desktop.sources /etc/apt/sources.list.d/claude-desktop-updates.sources && sudo dpkg-reconfigure claude-desktop
```

Finish by checking for the file `/etc/apt/apt.conf.d/50claude-desktop`.